Getting Claude Fable 5.1 to group independent tool calls depends on a reminder being at the end of the current request. In an agent loop, that spot follows the user message with the tool results, and it must be filled again whenever results are returned. The Claude API mechanism for this is the turn-scoped system message (beta, header `mid-conversation-system-clear-at-2026-08-21`), which is cleared when a newer user message appears. As a Python dictionary, the entry looks like this:

```python
{
    "role": "system",
    "content": "First privately list what you need next; then request every item "
    "that doesn't depend on another's result in this one response.",
    "clear_at": "next_user_message",
}
```